While debugging a support-chatbot service, a developer printed a customer record and saw a live Claude token in the log. Anyone holding that token could bill the customer until it expires. He wants a better record design.

For Linked billing, the Claude Platform OAuth beta feature with one credential per customer, Anthropic's Python refresh sample uses a dataclass whose two secrets are left out of its `repr`:

```python
@dataclass
class ConnectionTokens:
    refresh_token: str = field(repr=False)
    access_token: str = field(repr=False)
    expires_at: int  # Unix seconds
    refresh_expires_at: int  # Unix seconds
    on_hold: bool = False
    hold_reason: str | None = None

def client_assertion() -> str:
    return Path(os.environ["CLIENT_ASSERTION_FILE"]).read_text().strip()
```

`on_hold` is True when the refresh token might have been used, and `hold_reason` is `"lost"` or `"invalid_grant"`. The function `client_assertion()` reads the JWT that authenticates the app. You write `load_tokens(connection_id)` and `save_tokens(connection_id, tokens)` yourself, against your own secret store.